**Sending more than 20 strict tools in one request**

A developer who wants, say, 60 strict tools in one Claude API request exceeds what Claude Sonnet 5.5 allows, since that model's limit is 20 per request. Claude Sonnet 5.6 accommodates that count, with a ceiling of 256 strict tools. The increase is part of the higher schema complexity limits that Claude Sonnet 5.6 has compared with Claude Sonnet 5.5.